**Architecture review notes: three assumptions corrected before an Agent Skill went to production**

The proposal under review connected a custom Agent Skill, `deploy-notes`, to a production release system running on Claude Models on Google Cloud (Anthropic managed). An Agent Skill is a bundle of instructions and optional scripts with a `SKILL.md` file. Reviewers challenged three statements.

**"Our Claude Enterprise organization turned on scanning, so this Skill is covered."**
Skill content scanning applies to custom Skills uploaded in claude.ai and Claude Cowork. The proposal uploads `deploy-notes` through the Skills API, and scanning covers neither that route nor uploads through the Claude Console. The claim was removed.

**"The Skill sits in its own workspace, so only the release team can change it."**
On this platform each Skill does belong to a single workspace. An IAM role, however, applies to every workspace in the Google Cloud project, so the workspace does not limit who can read, use, or manage the Skill. The action item is a separate project for the release team.

**"It is mostly Markdown, so it is low risk."**
A Skill should be handled like a software installation, with special care in production systems that touch sensitive data or critical operations. Reviewers asked the author to address three threats in writing:

- *Tool misuse:* could file operations, bash commands, or code execution be called in harmful ways?
- *Data exposure:* could the Skill leak sensitive data that it can access to an external system?
- *External fetching:* does it pull content from URLs? Such content might carry malicious instructions, and a dependency that changes over time can compromise even a trustworthy Skill.